**Q: If Claude builds me a concept map with the Playground plugin, what's on screen and where?**

The concept-map template of the playground skill, in Anthropic's anthropics/claude-plugins-official repository, divides the page into three areas. A canvas sits on top and holds the draggable nodes and the edges between them, with a tooltip that appears on hover. Below the canvas are two panels side by side. One is a sidebar, which contains the knowledge levels, the connection types, the node list and the actions. The other is the prompt output panel, which shows the prompt that the playground generates and has a Copy button. That button is how you take the prompt from the HTML file back to Claude.